**Is OpenTelemetry tracing for Claude production-ready on Amazon Bedrock, or still beta?**

*We use both Bedrock and Claude Platform on AWS, and I keep mixing up what works where.*

The feature's status is stable, including on Amazon Bedrock and Amazon Bedrock (bedrock-runtime). It is also stable on the Claude API, Claude Platform on AWS, Claude Models on Google Cloud (Anthropic managed and Google managed), and Microsoft Foundry.

That status applies to the feature as a whole, which includes both SDK tracing and API tracing. API tracing, the kind set up through the Claude Console or the Admin API, has a shorter list: the Claude API, Claude Platform on AWS, and Claude Models on Google Cloud (Anthropic managed). Of your AWS deployments, Claude Platform on AWS supports API tracing, while neither Bedrock entry is on that list.